**Can I make plugins a requirement for just one repo? I don't control company-wide settings.**

Yes. Claude Code reads the same two plugin keys from a repository's `.claude/settings.json` that an administrator would put in managed settings for a whole fleet. `extraKnownMarketplaces` registers a marketplace (a catalog of plugins), and `enabledPlugins` names plugins as `plugin-name@marketplace-name`:

```json
{
  "extraKnownMarketplaces": {
    "your-marketplace": {
      "source": { "source": "github", "repo": "your-org/your-marketplace" }
    }
  },
  "enabledPlugins": {
    "code-formatter@your-marketplace": true
  }
}
```

Placed in that file, the keys cover the repository's contributors only. Trust is the condition to watch: the `extraKnownMarketplaces` entries take effect only in a folder the contributor has trusted. In an untrusted folder Claude Code skips them and prints no message, so a missing marketplace comes with no warning.